When a long-running tool produces output in stages, an application using async tools on the Claude Messages API passes on each piece only once. Suppose an earlier update told Claude that `test_login` failed: the next update leaves that line out and carries just what has appeared since. The job ID is the only thing that gets repeated, and the text makes clear that the job hasn't finished. These are the guidelines for the `content` field of a progress update, which is a late `tool_result` block sent with `status: "running"` for a call still in progress.